A developer at a warehouse-planning software company sends a test message on behalf of a client, and the call fails with `storage_bucket_required`. The bucket exists in Cloud Storage, so the error seems puzzling.

This error belongs to Enterprise Frontier Safeguards (EFS), the beta feature on Claude Models on Google Cloud (Google managed) that keeps retained prompts and responses in the platform's own bucket. It calls for two checks: that the region's bucket is active, and that EFS is turned on for the project.

For the first check, retrieve the saved data controls with admin access in the Python SDK, and look for the status `active`:

```python
client = anthropic.Anthropic()

controls = client.beta.organization.providers.google.projects.data_controls.retrieve(
    "123456789012"
)

print(controls)
```

The argument is the number of the project that calls Claude. For the second check, confirm that the project is turned on in the Verification Portal and that Google enrolled it.